**Running Claude Code through a cloud provider**

To use Claude Code through Microsoft Foundry, Amazon Bedrock or Google Cloud's Agent Platform, set the environment variables that the provider requires, and do so before starting `claude`. Users of Bedrock or Agent Platform who prefer guided configuration have a second route, an interactive setup wizard covering those two providers. The wizard starts when the user selects **3rd-party platform** at the login prompt.